**How one tenant's context can reach another tenant's agent session**

If a customer's context turns up in a different customer's agent session, and both sessions run in the same container, look at what gets loaded from disk. A multi-tenant container that leaves the Claude Agent SDK on its defaults is exposed to this leak, since the SDK picks up two kinds of files from the filesystem unless told otherwise: settings and `CLAUDE.md` memory files. Either kind can pass context between tenants.